Entra ID compares a redirect URI's scheme, host and path exactly, and the port is the only part that it ignores. For that reason `localhost` cannot stand in for `127.0.0.1` on the app registration for Claude Desktop on 3P (third-party) with Microsoft Foundry. The redirect URI to register is `http://127.0.0.1/callback`, added through **Add a platform → Mobile and desktop applications**. It serves the browser sign-in flow, which is in use when `inferenceFoundryAuthFlow` is `browser`.